**Built-in help subcommand for Claude Code slash commands**

`documentation-patterns.md` is a reference file of the command-development skill, part of the plugin-dev plugin in Anthropic's claude-plugins-official GitHub repository. It recommends that a complex Claude Code slash command include its own help subcommand. The template tests the first positional argument, `$1`, against three spellings: `help`, `--help` and `-h`. On a match it prints the help text and exits, so regular command processing is never reached.

```markdown
if [ "$1" = "help" ] || [ "$1" = "--help" ] || [ "$1" = "-h" ]; then
  **Command Help**

  USAGE:
    /command [subcommand] [args]

  Exit.
fi

[Regular command processing...]
```

The excerpt omits the middle of the help text.